Claude Code was opened by Cox Communications to its broader workforce, and adoption reached roughly 2,500 people, more than half of them in non-technical roles, according to Anthropic's June 29, 2026 case study. Employees built their own agents with it, separate from the enterprise systems built with Accenture. Cox governed this citizen development with guardrails and open visibility into usage and spend, so that it would not become shadow IT.